**Q: For years of habit's sake I tune how deeply Claude thinks with `budget_tokens`. Has something taken its place on newer models?**

Yes, the effort parameter. On February 5, 2026, Anthropic announced that effort replaced `budget_tokens` for controlling thinking depth on new Claude models. The same day, effort stopped requiring a beta header and gained support for Claude Opus 4.6.

Effort was not new at that point. It first shipped in beta on November 24, 2025 for Claude Opus 4.5, as a way to control token usage by trading response thoroughness against efficiency. The February release widened its role from a beta option on Opus 4.5 to the control for thinking depth on new models.